A tooling developer's script splits each repository string on one slash and expects a real name on the right, and it broke on `acme-labs/*`. The string came from the `repositories` array, the write-access list returned by the Claude API's beta Get Bundle Repositories endpoint for a Claude Tag Bundle. Entries there take these forms:

- `owner/repo` names one repository, as in `acme/api`.
- `owner/*` stands for every repository that Claude's GitHub App reaches in that GitHub organization.
- On a GitHub Enterprise host, `host/` comes in front of the entry.

The parser should treat `*` as covering whatever the App reaches in that organization, and it should allow for a leading host segment on Enterprise entries. The `read_only_repositories` array is spelled the same way.